During a demo at a property-management software firm, someone opens claude.ai beside the developer's new report and counts rows. The admin screen lists more security items than the report does, and one sign-off is missing. The developer starts hunting for a parsing error.

The code may be fine. The screen is the Security posture page in Organization settings, headed Security Center, and the report reads the Compliance API's Security posture results endpoint for a Claude Enterprise organization. The page, the endpoint, and the Activity Feed do not always show the same thing, because the endpoint's response leaves out some controls (recommended settings or practices) and some attestations (a person's recorded statement about a control).

The report should label its rows as the controls that the endpoint listed. An absent control or attestation is not evidence that someone removed it; the Activity Feed records when a person clears one.